**`backend: s3` setup**

`backend: s3` makes an Amazon S3 bucket the file store for the preview Files API on self-hosted Claude Managed Agents running on Kubernetes. Create the bucket in the AWS account that holds the server's identity. The server's workload identity needs permission to get, put, delete, and list objects, and to abort multipart uploads. In the server values file:

```yaml
server:
  config:
    files:
      store: {backend: s3, s3: {bucket: <bucket>, region: <region>}}
```